While paging through Claude sessions, a developer sees a last-activity time slightly earlier than the moment a coworker says he last sent a prompt. The session was still running during the export.

On the Claude Compliance API's list endpoint for local sessions, `updated_at` is a lower bound. It can momentarily trail the true last activity when a session is still active at a page boundary or at the upper end of a `created_at` window. To get the exact latest retained inference call, she can retrieve the session or its messages:

```bash
curl https://api.anthropic.com/v1/compliance/apps/sessions/local/$LOCAL_SESSION_ID \
    -H 'anthropic-version: 2026-10-21' \
    -H "Authorization: Bearer $ANTHROPIC_COMPLIANCE_API_KEY"
```

One exception applies. If `truncated` is true, meaning the session exceeds the 100,000 inference calls that can be returned for one session, `updated_at` remains a lower bound even on retrieval.